The Cyber Verification Program, like similar programs, can give an organization access that its App Attest apps still can't use. An iOS or macOS app that calls the Claude API through App Attest may use any Claude model available to all customers. Relaxed safeguards and models needing special access, such as Claude Mythos models, are excluded. The reason is that anyone can install the app.